Secondhand clothing listings give a Ruby resale marketplace two different headaches. Condition should be one of three grades, but sellers phrase it freely. Size is sometimes a number such as 10.5 and sometimes a word such as "Medium".

The Claude Ruby SDK has a separate helper for each case in structured outputs, the feature that makes Claude's reply match a schema. `Anthropic::EnumOf[:a, :b]` fits a field restricted to a fixed set of values. `Anthropic::UnionOf[T1, T2]` fits a field whose type can vary, and the SDK maps it to `anyOf` in the JSON schema.

```ruby
class Listing < Anthropic::BaseModel
  required :condition, Anthropic::EnumOf[:new, :good, :worn]
  required :size, Anthropic::UnionOf[Float, String]
end
```

Condition is a choice among known values, so it gets the enum. Size is a choice among types, so it gets the union. Send the class with `output_config: { format: Listing }` in `client.messages.create`.